**Q: When I delete a credential from a Claude Tag bundle in Rust, I get the same credential type back as with retrieve, right?**

No, deletion has its own return type. The Anthropic Rust SDK handles a single credential at `/v1/organizations/claude_tag/bundles/{bundle_id}/credentials/{credential_id}`, through the beta resource `client.beta().organization().claude_tag().bundles().credentials()`. Reading it with `retrieve(CredentialRetrieveParams)` sends a `GET`, and changing it with `update(CredentialUpdateParams)` sends a `POST`; those two return `BetaClaudeTagBundleCredential`. Removing it with `delete(CredentialDeleteParams)` sends a `DELETE` and returns `BetaClaudeTagDeletedBundleCredential` instead. All three paths include both the bundle ID and the credential ID.

```rust
// params: CredentialDeleteParams
client.beta().organization().claude_tag().bundles().credentials().delete(params).await
```